Bringing an existing CoDesign / CE.SDK design in line with a brand kit or brand style means changing its colors and fonts, handling the logo and applying treatment by role. This work follows rules, which sets it apart from a free-form style change. Within the CoDesign plugin in the Claude marketplace, the skill for this rules-governed restyle is brand.